A 400 error that appears right after a migration to Claude Sonnet 5 may come from settings left over in the request. This model rejects three parameters, a restriction that is new for the Sonnet class, and the stylistic variety once obtained that way should now come from system-prompt instructions. The three to look for and remove are these:

```text
temperature
top_p
top_k
```